A chief information officer at a hospice organization is tired of fielding every request to enable the Slack assistant, and he considers handing admin rights to the whole help desk.

For Claude Tag, the Claude app that works in Slack channels, only an Owner of the Claude organization or a Claude Tag admin can change the **Respond in all channels** switch or an **Enable Claude Tag** switch. Those switches decide where Claude is active, so anyone with the **Claude Tag Admin** permission can turn Claude on in a channel. Claude Tag is not covered by Anthropic's Business Associate Agreement, and channels where it works must be free of protected health information (PHI).

He should give **Claude Tag Admin** only to people he trusts to approve a channel as PHI-free. The **Allow direct messages** toggle stays with Owners alone.